**Headers for a Security posture request**

*First time touching the Compliance API. Which header carries the key when I ask for Security posture results from a shell, and what else has to be sent?*

Two headers do the job. Your Compliance Access Key goes in `x-api-key`, and the version goes in `anthropic-version`. With cURL, and an example organization UUID in the path, the request looks like this:

```bash
curl --fail-with-body -sS \
  "https://api.anthropic.com/v1/compliance/organizations/91012d09-e48b-438e-a489-1bebfd8fa6f9/security_posture" \
  -H "x-api-key: $ANTHROPIC_COMPLIANCE_ACCESS_KEY" \
  -H "anthropic-version: 2026-10-21"
```

Swap in the `uuid` of your own linked organization, and set `ANTHROPIC_COMPLIANCE_ACCESS_KEY` to a key that covers it and holds `read:compliance_org_data` or `read:org_audit`. Keep the `anthropic-version: 2026-10-21` line, because a request without that header returns 400.